A developer building a Rust telemetry summarizer for weather stations calls Claude Opus 4.6 on Amazon Bedrock's `bedrock-runtime` endpoint and gets a 400 error back. His client builder sets a region but nothing about the API version.

The latest SDK sends API version `2026-10-21` by default, and models numbered 4.6 or lower don't support it on Bedrock. In Anthropic's Rust SDK, those models require a default header on the builder from `anthropic::platforms::bedrock`:

```rust
use anthropic::{
    platforms::bedrock,
    types::messages::{MessageCreateParams, MessageParam},
};

#[tokio::main]
async fn main() -> anthropic::Result<()> {
    let client = bedrock::ClientBuilder::from_env()
        .region("us-west-2")
        .default_header("anthropic-version", "bedrock-2023-05-31")
        .build()?;

    let model = "us.anthropic.claude-opus-4-6-v1";
    let question = MessageParam::user("Hello, world");
    let params = MessageCreateParams::builder()
        .model(model)
        .max_tokens(256)
        .messages([question])
        .build();
    let message = client.messages().create(params).await?;
    Ok(())
}
```

The chain is `from_env()`, `region(...)`, the header, then `build()?`. The header is needed whichever routing he picks: the `us.` ID shown here for the US regional endpoint (CRIS), or `global.anthropic.claude-opus-4-6-v1` for the global endpoint.